**Sending a raw JSON schema to the Claude API**

Structured outputs is the Claude Platform feature that makes Claude's response follow a JSON schema supplied with the request. Some schemas originate as a type in the developer's programming language, but many already exist as plain JSON. They are stored in a file, taken from an OpenAPI spec, or assembled by code at runtime. In those cases the schema is sent directly as a raw JSON schema.

In a Messages API request the schema lives inside `output_config.format`. That object has a `type` of `"json_schema"` and a `schema` field holding the schema itself:

```json
{
  "model": "claude-opus-5-6",
  "max_tokens": 1024,
  "messages": [
    {"role": "user", "content": "John Smith wants to schedule a demo. Extract the details."}
  ],
  "output_config": {
    "format": {
      "type": "json_schema",
      "schema": {
        "type": "object",
        "properties": {
          "name": {"type": "string"},
          "demo_requested": {"type": "boolean"}
        },
        "required": ["name", "demo_requested"],
        "additionalProperties": false
      }
    }
  }
}
```

The line `"additionalProperties": false` is a requirement of the feature. It belongs on every object in the schema, so a schema with nested objects repeats it at each one, and the top level is only the first place to set it.

Claude's answer arrives in the response's text content block. For the request above, sent to `claude-opus-5-6`, that block holds JSON with a string `name` and a boolean `demo_requested`, which the calling program parses as it would any other JSON text.